One strong model at the right effort is the default configuration when an eval-driven search tries to lower the cost of a Claude-powered app. On the cost-score plane, where setups are compared by cost and eval score together, it beat every team shape (arrangement of multiple models) in every measured comparison. Those comparisons ran on representative benchmark evals, so treat them as the expected shape of results and re-measure on the app's own eval.